A row from the Usage and Cost Analytics API, a beta API on Claude Platform that reports an organization's historical token usage and cost, is built from three parts. The first is the period the row covers, given by `starting_at` and `ending_at`. The second is `group`, an object holding every dimension, meaning each attribute such as `model` that results can be broken down by. The third holds the metrics: it is named `usage` on `GET /v1/organizations/analytics/usage` and `cost` on `GET /v1/organizations/analytics/cost`.